Prompt cache read pricing on Claude Platform is set per model, as a multiplier on that model's base input price. A cache read pulls a stored prompt prefix from the prompt cache. Claude Fable 5.2, Claude Mythos 5.2, Claude Fable 5.1 and Claude Mythos 5.1 use 0.025x. Claude Opus 5.6, Claude Opus 5.5, Claude Sonnet 5.6 and Claude Sonnet 5.5 use 0.05x. Every other model uses the standard 0.1x. Because three multipliers apply to different base prices, one cache read figure cannot cover all Claude models.